Staying compatible across SDK updates is the reason that the Claude marketplace listing for VillageSQL Skills gives for how its extension builder learns the VillageSQL Extension Framework (VEF) API. Live SDK headers supply the current API through dynamic discovery, in place of hardcoded references. The skill that works this way is `vsql-extension-builder`, which builds VillageSQL (MySQL) extensions.